**Q: I thought the prompt cache only cared about my messages. My Claude API chat app swaps its structured outputs format depending on what the user asks. Harmless?**

It has a cost. Changing the structured outputs format in the middle of a conversation invalidates the prompt cache. The input that had been cached counts as uncached again, and every uncached input token adds to the time to first token.

A second wait can come on top: if the format you swap to is a new or changed schema, it pays a one-time delay while it compiles. When latency matters, keep the format steady through the conversation. If you redesign the schema to cover more kinds of request, check the result on your eval.